To turn a Claude response `r` into a claim decision in Python, the code scans the content blocks for the first tool call and looks its name up in `TERMINAL`, a mapping from final-action tool names to verdicts, falling back to `"NONE"` if no tool was called:

```python
verdict = next((TERMINAL[b.name] for b in r.content if b.type == "tool_use"), "NONE")
```

The response comes from `client.messages.create` on a Sonnet model with `max_tokens=2048`, `thinking={"type": "adaptive"}`, `output_config={"effort": "medium"}`, a condensed rule card as `system`, and only final-action tools in `tools`. That request is the orchestrator call of the Claude Cookbook's decomposed claims agent (August 9, 2026).